**Q: I decoded the token from a Claude Code session in our self-hosted environment, and there's a deeply nested `act` object. What is it, and where in it is the person who started the session?**

The `act` claim is an RFC 8693 delegation chain inside the signed JWT that sessions in self-hosted environments (public beta, Team and Enterprise plans) receive in `CLAUDE_CODE_SESSION_ACCESS_TOKEN`. It records the full delegation path: from the user or service identity that created the session, down to the environment whose secret admitted the runner, and finally the identity that created that secret.

You don't need to walk the nesting to find the creator. The creator is the outermost actor, so the top-level `act.sub` identifies them directly. The creator can also be your organization's service identity rather than a person.